Latency, the time a Claude response takes, can be brought down in four ways on Claude Platform: by choosing the model, by choosing the effort level, by shaping the prompt, and by streaming the output. On model choice, Claude Haiku 5.5 has the comparative rating Fastest in the current lineup, and Claude Sonnet 5.6 is rated Fast. These ratings are relative, and actual latency depends on prompt length, output length, and thinking effort.